A pharmacologist wants to know which regions of chromatin open or close after cells are treated with a compound, but his finished results contain no comparison between treated and control groups. According to the nf-core/atacseq 2.1.2 reference in the bio-research plugin (anthropics/knowledge-work-plugins), differential accessibility analysis uses a separate design file. It is a CSV with the columns `sample,condition`:

```csv
sample,condition
CONTROL,control
TREATMENT,treatment
```

The file is passed to the run with this option:

```bash
--deseq2_design design.csv
```

The reference lists the `deseq2/` folder in the results as appearing if `--deseq2_design` is provided, which explains why his first run lacked it. In the reference's example, the design file uses the names `CONTROL` and `TREATMENT`, the same names that appear in the `sample` column of the example samplesheet.